**`CLAUDE_GATEWAY_LOG_FORMAT=json`**

`CLAUDE_GATEWAY_LOG_FORMAT=json` is an option for the Claude apps gateway that was added in Claude Code 2.1.319. With it set, the gateway's operational log lines become JSON with three fields: `severity`, `time` and `message`. It is meant for log collectors that read the level from a field.

```bash
CLAUDE_GATEWAY_LOG_FORMAT=json
```